A game studio's tools programmer, Tomás, wants to check whether his TypeScript Agent SDK script really delivers the project's CLAUDE.md to Claude. He would rather not run any extra server; a folder of files he can open in an editor is enough.

Raw request logging in Claude Code fits. When the `OTEL_LOG_RAW_API_BODIES` environment variable has the value `file:<dir>`, Claude Code writes the body of every request it sends into that directory. In the Claude Agent SDK, environment variables go through the `env` option. In TypeScript that option replaces the inherited environment, so `process.env` has to be spread into it:

```typescript
options: {
  env: {
    ...process.env,
    OTEL_LOG_RAW_API_BODIES: "file:/tmp/claude-requests"
  }
}
```

Tomás can then read the saved bodies, which show context that the SDK message stream omits, such as his CLAUDE.md content.